Six endpoints for tunnels plus four for tunnel certificates make up the ten endpoints documented for the Claude platform's Tunnels API. Create, get, list and archive operations exist for both tunnels and certificates. The two additional tunnel operations are reveal token and rotate token. Certificate paths are nested under `/v1/tunnels/{tunnel_id}/certificates`. Every one of the ten needs the header `anthropic-beta: mcp-tunnels-2026-06-22` and is part of a research preview that can change with no deprecation period.